**Getting a full PowerPoint deck back sooner**

Shortening the wait for a complete slide deck was the stated aim of an update listed in Anthropic's Claude changelog. The update has several slides built at the same time, which the entry describes as being "for faster decks." The product that received this parallel slide building is Claude for PowerPoint, Anthropic's Claude product for working in PowerPoint.